**Claude Code 2.0.57: plan feedback and VSCode streaming**

Claude Code 2.0.57 was a release of Anthropic's agentic coding tool with two listed changes. It added a feedback input that appears when rejecting plans, which allows users to tell Claude what to change. For VSCode, it added streaming message support so that responses are displayed in real time.